Claude in Chrome normalizes product specs when it builds a comparison from several websites. If one page labels a field "Memory" and another calls it "RAM", both values end up under the same heading. Claims phrased in different ways, such as a battery rated "up to 15 hours" on one site and "12 hrs mixed use" on another, are turned into comparable estimates. The extension, available on paid plans, can also pull specs that a page tucks inside a collapsible section such as a "Tech Specs" accordion.